**A 400 error while editing a federation rule**

When a request to change a workload identity federation rule in the Claude API fails with HTTP 400, two possible causes are worth checking. The request may name a service account or workspace that doesn't exist in your organization. Or the rule may have been archived, which makes it impossible to update; the way forward then is a newly created rule. Both rejections come from the Update Federation Rule endpoint, `POST /v1/organizations/federation_rules/{federation_rule_id}`.